Which key should a team on AWS or Google Cloud create for the Compliance API? On two specific platforms the answer is none, because authentication there relies on the platform's own credentials. Elsewhere, calls to `/v1/compliance/*` use a Compliance Access Key or an Admin API key. The platforms that use their own credentials instead are Claude Models on Google Cloud (Anthropic managed) and Claude Platform on AWS.